`/ai-governance-legal:policy-starter` is the command that runs the policy-starter skill in Anthropic's claude-for-legal repository. It accepts an optional scope hint, such as 'firm-wide', 'legal team only' or 'update existing'. The skill is intended for requests to generate a first-cut internal AI policy. It can be called bare or with a description of the need:

```
/ai-governance-legal:policy-starter
/ai-governance-legal:policy-starter "we need an AI policy for our 30-lawyer firm"
/ai-governance-legal:policy-starter "update our existing policy for the 2026 state AI laws"
```